**Q: We push Claude Desktop settings to our Macs with both a machine profile and a user profile, and I've always assumed both get read. Is that still right?**

That stopped being true with Claude Desktop v6.6395.0 (2026-11-17). In a breaking change, Claude Desktop on macOS began ignoring a user-level configuration profile wherever a machine profile, meaning a computer-level profile, exists.

Before you update Macs to that version, move every setting you still need from the user-level profile into the machine profile. Retention periods are among the settings to move. If a Mac has already updated, open Claude Desktop's diagnostic report, which lists the settings that were lost, and use it to see what the machine profile is missing.